**Web Fetch in Claude Desktop on 3P**

Web Fetch is a built-in Claude Desktop tool that retrieves the contents of a specific URL. In Claude Desktop on third-party (3P), a fetch made in the Claude tab runs in the Claude Desktop main process on the user's own device. The model's only input is the target URL: it cannot set headers, a request body, or credentials. Every request goes out with the app's own browser-style `User-Agent` header, and that header includes `Claude/<app version>`.